**A setup script that stalls waiting for a secret**

A build engineer named Farid writes a CI job that adds a remote server to Claude Code. The command works at his desk, where he types the app's secret when asked, but nobody is present to answer that question in the pipeline.

The server is an MCP (Model Context Protocol) server with pre-configured OAuth credentials, and the `--client-secret` flag of `claude mcp add` normally prompts for the secret. Setting the `MCP_CLIENT_SECRET` environment variable skips the interactive prompt:

```bash
MCP_CLIENT_SECRET=your-secret claude mcp add --transport http \
  --client-id your-client-id --client-secret --callback-port 8080 \
  my-server https://mcp.example.com/mcp
```

The `--client-secret` flag stays in the command. The variable matters only when the server is added: authenticating later with `claude mcp login` or from `/mcp` uses the stored secret and doesn't read `MCP_CLIENT_SECRET`.